**Does eligibility for zero data retention cover every model?**

Not without qualification, at least for Claude's shell access. Restrictions apply to Covered Models, so the model in use matters when reading the eligibility status. With that condition noted, the feature that lets Claude ask an application to run shell commands is zero data retention (ZDR) eligible. That feature is the bash tool, `bash_20250124`, a client-side tool whose commands run in the developer's own environment.